Docking stations in a bike-share app sometimes release one bicycle to two riders. The backend developer wants several independent opinions on each fix, so her setup script creates a new reviewer definition per opinion.

Claude Managed Agents (beta; the Python SDK sets the `managed-agents-2026-04-01` header automatically) needs only one. In a multiagent session, a lead agent delegates to the agents on its roster, and one rostered agent can be spawned many times. Each spawn runs in its own thread with its own conversation history, so the lead can send the same review brief to several read-only reviewer threads.

```python
multiagent={"type": "multiagent_20261001",
            "subagents": {"type": "enabled", "predefined_agents": [reviewer.id, {"type": "self"}]},
            "workflows": {"type": "enabled"}}
```

Here `reviewer` is an agent with only `read`, `glob` and `grep` enabled. The pattern is for code changes. An agent that answers questions one at a time should not get extra checkers.